The shopify-cro-experiments skill belongs to Shopify Sales & CRO Skills - Automations.app, a plugin in the Claude marketplace. It takes a concrete observation from a supplied Shopify storefront URL and turns it into a measurable conversion rate optimization (CRO) experiment. The areas it is meant for include product pages, collections, offers, signup and cart recovery.